**Retrieve a Message Batch is idempotent**

The Retrieve a Message Batch endpoint of the Claude API, `GET /v1/messages/batches/{message_batch_id}`, is idempotent, which means that repeating the same request has no further effect beyond that of a single call. The endpoint can be used to poll for completion: an application calls it again and again with the same batch ID to learn whether the Message Batch has finished.